**I run our LLM gateway for Claude Desktop on third-party (3P). A user has one conversation that fails on every message, though new ones are fine. What should I look for in the logs?**

Find a failed request from that conversation that carries earlier thinking blocks, and read the provider's response to it. Check whether the message says a thinking block is `bound to a different conversation`, or that a thinking block's signature is invalid.

If it does, put the provider's response next to the one your gateway actually returned to Claude Desktop for the same request. Compare two things: the status code and the error body. A difference in either one is covered by the gateway requirements for preserved thinking, so review your gateway against those requirements.